The count of CI jobs entering a service should match the count leaving it, and Sachin Malhotra names this as the thing to ensure above other measurements. It belongs to his broader recommendation to instrument services so that Claude can observe them. With that visibility, he claims, Claude hill-climbs and makes incremental fixes much better and faster than engineers working by hand. Malhotra published the advice on September 14, 2026, drawing on his work scaling the test impact analysis service at Anthropic.